The data-visualization skill in Anthropic's Data Analyst plugin (anthropics/knowledge-work-plugins) advises avoiding pie charts and using bar charts instead, reasoning that "Humans are bad at comparing angles." Its exception applies only when there are fewer than 6 categories and exact proportions matter less than a rough comparison. The skill judges donut charts slightly better than pies while sharing the same fundamental issues, and limits them to a single KPI (key performance indicator) display at most.